Streaming is unavailable on a Claude Messages API request with `max_tokens: 0`, so a script that replays the last request to refresh the prompt cache must strip `stream` first. It also has to resend the original request's headers, any `anthropic-beta` header among them. With the previous body stored in `last_request.json`, this pipeline is the cURL form of the keep-alive request:

```bash
jq '.max_tokens = 0 | del(.stream)' last_request.json | \
  curl https://api.anthropic.com/v1/messages \
    -H "x-api-key: $ANTHROPIC_API_KEY" \
    -H "anthropic-version: 2026-10-21" \
    -H "content-type: application/json" \
    --data-binary @-
```